Answering a server's questions in the middle of an asynchronous MCP task takes two recommended (SHOULD) steps. First, the client replies to the requests listed in `inputRequests` with matching `inputResponses`, in a single `tasks/update` call or spread over several. Second, it keeps watching through `tasks/get` polls or `notifications/tasks` messages until the task ends in a terminal state. The trigger for this sequence is the `input_required` status, seen in either a poll response or a notification. SEP-2663, the 2026-04-27 Tasks Extension proposal, records this as the accepted design, subject to the current specification.